Felix, a product designer, keeps a Slack channel that only he posts in. He pastes half-formed questions there, along with notes like "told Mia I'd send mockups Thursday." Nobody answers the questions, and the promises slip out of view.

Claude Tag, which is Claude in Slack, covers this with its "Work from your own channel" use case, available to anyone. Claude answers scratch questions, digests channels Felix doesn't follow, and chases the things he said he would do. He mentions `@Claude` in his channel to ask a quick question or request a digest of a channel he never reads. No connections are required; a connection is an outside tool an admin links for the channel. An issue tracker or GitHub is optional. The work can also be set up as a routine, a scheduled job, so he need not ask each time.